Traffic containing protected health information (PHI) stays where it already runs, in the company's current organization, and everything without PHI goes through a different one. The order of work in that second organization is to accept the terms first, then complete setup and onboard customers. The current organization is left without the feature. A company on Claude Platform uses this split to offer Enterprise Frontier Safeguards (EFS) to its customers while keeping PHI out of EFS.